# How to set up payment and invoice details on a Claude Team plan

Billing changes on the Claude Team plan go through an organization Owner, either in the settings or by authorizing a request to Anthropic's Support team. These steps cover the card, the name on invoices, and the inbox that receives them.

**1. Choose a card.** The Team plan takes credit cards, debit cards, and prepaid cards. Other forms of payment aren't accepted at this time, and that includes ACH bank transfers.

**2. Enter the card as an Owner.** Go to Organization settings > Billing to update the payment method. Check the billing address with care, because it determines the organization's tax jurisdiction.

**3. Decide which name appears on invoices.** If invoices should carry a name other than the one tied to the card, check the "Use a different name on invoices" box. An Owner does this while adding or updating the payment method, in the same Organization settings > Billing area. A company that pays with a founder's card, for example, can use the box to put the company name on its invoices.

**4. Confirm who receives invoices.** Changing the billing email address, or adding more addresses, is a request to Anthropic's Support team. Two conditions apply:

- An organization Owner must authorize the change.
- For additional invoice recipients, the account Owner must be copied on the request.

After the request is approved, all future invoices are sent to the new address or addresses.